Claude 3 Haiku was fine-tuned by Anthropic to moderate online comments on internet forums, a task that included identifying insults, threats and explicit content. Anthropic reported the outcome in its July 10, 2024 announcement of fine-tuning in Amazon Bedrock: classification accuracy improved from 81.5% to 99.6%, while tokens per query were reduced by 85%.